When settings change what a task produces, Claude can be given a skeleton to adapt instead of either loose prose or a fixed command. For reports, an Agent Skill offers a Python function whose parameters set the output format and whether charts appear, with comments standing in for the steps:

```python
def generate_report(data, format="markdown", include_charts=True):
    # Process data
    # Generate output in specified format
    # Optionally include visualizations
```

The accompanying instruction is "Use this template and customize as needed". A parameterized template of this kind is medium freedom, the level between high and low.